The central knowledge base of an AI-driven modernization, in Anthropic's article "How to prepare for AI-driven code modernization projects," is everything the agentic workflow may need, placed on the file system or over MCP where Claude can reach it. It holds the target (the desired end state), the certificate (the conditions for a correct change), the promotion policy (the path to production), the codebase, documentation, and whatever data sources or tooling the certificate requires. Once it exists, the article says, "building the modernization workflow is the easy part."